**What does the Claude Tag API send back when I create a domain entry?**

You get a `bundle_domain` object: the host rule you created, with its ID and all defaults populated. For an allow entry that specified only a host:

```json
{
  "type": "bundle_domain",
  "id": "apr_01Tk7mWb4XcQ9dF2yLs8Vn3e",
  "bundle_id": "capp_011CZkZjLP1cWxj5EtMmdgbq",
  "match": {
    "hosts": ["status.example.com"],
    "ports": [443],
    "methods": ["GET", "HEAD", "OPTIONS"],
    "path_patterns": null,
    "condition": null
  },
  "action": { "type": "allow" },
  "read_only": false,
  "created_at": "2026-12-16T10:12:45Z",
  "updated_at": "2026-12-16T10:12:45Z"
}
```

Entry IDs start with `apr_`, and `bundle_id` names the Claude Tag Bundle that holds the entry. The `match` object shows which requests the entry covers. Use a wildcard host if you want subdomains included, and add path patterns to cover only certain paths. This API is in beta and restricted to Claude Enterprise organizations.